When can you set up a bucket and key that your customer will hold? After Anthropic's approval, which you reach by taking the customer through onboarding first. That customer also has to be eligible, and this stays true whether or not your end users can send Claude open-ended prompts and get open-ended output, that is, whether your offering is promptable or non-promptable. Both rules apply to customer-held storage in Enterprise Frontier Safeguards (EFS), which is in beta for companies offering it to their customers.